**Two audiences, two messages in "Zero Trust for AI Agents"**

Anthropic's guide "Zero Trust for AI Agents" closes by addressing security leaders and technical builders separately. The two messages differ in emphasis.

| | Security leaders | Architects and engineers |
|---|---|---|
| Focus | Why to act now | How to proceed |
| Main points | Compliance deadlines are real, and the threat landscape is moving. | Start at the Foundation tier, validate controls, and advance through the tiers as deployments scale. |
| Distinctive advice | Building controls now costs less than retrofitting them after an incident. | Make the "impossible vs. tedious" test a standing question in design reviews. |

The message to leaders also carries a prediction. The guide holds that the organizations best positioned for this shift will not necessarily be those with the most advanced AI. It expects the advantage to go to organizations with fundamentals strong enough that AI-assisted scanning finds fewer bugs in the first place, and with agent deployments "architected for breach from day one."

The message to builders relies on the guide's three-tier framework, which exists to accommodate organizations with different needs. Foundation is the tier to begin with, and progress is meant to be systematic, driven by growing deployments and rising risk.

Both messages assume that the threats will keep changing. Leaders are told the landscape is moving, and engineers are told that defenses should evolve as threats do. The guide says the same of the framework itself, calling its tiers a roadmap rather than a finish line, since controls must advance along with the threats.